A logistics startup's agent should edit the route planner's code and open pull requests. The agent definition already declares the GitHub MCP server, and the developer supplied a single GitHub token, expecting it to cover everything.

Two separate credentials are involved in Claude Managed Agents (beta). The `authorization_token` on the `github_repository` resource is the repo clone token, used for git access to the repository mounted in the container. The GitHub MCP OAuth credential lives in a vault, attached with `vault_ids`, and authenticates MCP tools such as `create_pull_request`.

A TypeScript session that supplies both:

```ts
const session = await client.beta.sessions.create({
  agent: agent.id,
  environment_id: envId,
  vault_ids: [vaultId],
  resources: [{
    type: 'github_repository',
    url: 'https://github.com/owner/repo',
    authorization_token: process.env.GITHUB_TOKEN,
    checkout: { type: 'branch', name: 'main' },
  }],
});
```

Here `vaultId` identifies the vault holding the OAuth credential, and `checkout` starts the clone on `main`.